A QA automation specialist wrote his own MCP server, an external server that supplies tools to Claude Code, to drive web pages during testing. He named it "Claude Browser" in his configuration, and after updating to Claude Code 2.1.205 it will not register under that name.

The name is reserved. Claude Code 2.1.205 reserved the MCP server name "Claude Browser" alongside "Claude Preview". The release did this ahead of a rename of a pane in Claude Desktop.

As a result, user-configured MCP servers can no longer register under either "Claude Browser" or "Claude Preview". Switching from one of those names to the other will not help him. He needs to give his server a different name in its configuration.